**Command to save MCP tunnel logs on Helm before shutdown?**

*Compromised Claude Enterprise MCP tunnel, installed with Helm. I want both current and previous container logs.*

Run this loop, which calls `kubectl logs` with `--previous=false` and then `--previous=true`, appending both results to `~/tunnel-logs.txt`:

```bash
for p in false true; do
  (umask 077; kubectl logs -n mcp-tunnel -l app.kubernetes.io/instance=mcp-tunnel --previous=$p \
    --all-containers --prefix --timestamps --tail=-1 --ignore-errors --request-timeout=20s >> ~/tunnel-logs.txt)
done
```

If your install has another name, use it in place of `mcp-tunnel`. Pick a new file name for each further install, and keep log saving to 1 minute at most. The file can hold sensitive data, so copy it to a safe system without delaying the shutdown.